**Tool search in Go: which variants exist, and what `Type` does each take?** *Autocomplete offers constants that seem to repeat their own name. Real?*

They are real, repetition included. The Anthropic Go SDK has two tool-search params, one for regex and one for BM25, and each needs its `Type` set explicitly. Most Anthropic-defined tools can be declared with `{}`, but here `Type` is a string enum. `ToolSearchToolRegex20251119Param` pairs with the regex constant and `ToolSearchToolBm25_20251119Param` with the BM25 constant. Only the BM25 names have an underscore before `20251119`.

```go
regex := anthropic.ToolSearchToolRegex20251119Param{
    Type: anthropic.ToolSearchToolRegex20251119TypeToolSearchToolRegex20251119,
}
bm25 := anthropic.ToolSearchToolBm25_20251119Param{
    Type: anthropic.ToolSearchToolBm25_20251119TypeToolSearchToolBm25_20251119,
}
```